A manufacturer's engineering help bot already has a name and a tone, yet it guesses when a question is vague and gives advice without tying it to any standard. The developer wants to spell out how the bot should conduct itself.

On Claude Platform, a role prompt (a prompt that casts Claude as a particular persona) can include explicit rules for interaction. Anthropic's enterprise chatbot example, in which Claude plays AcmeBot for the fictional AcmeTechCo, places these rules in the user turn after the user's query:

```text
Your rules for interaction are:
    - Always reference AcmeTechCo standards or industry best practices
    - If unsure, ask for clarification before proceeding
    - Never disclose confidential AcmeTechCo information.
```

The first rule targets the unanchored advice and the second targets the guessing, while the third marks what the persona must not share. The developer can swap in the manufacturer's name and keep the rules that apply.